**Outbound list, inbound list: the rule for picking one**

Anthropic's outbound address list covers connections that Anthropic starts toward your systems, and its inbound list covers connections that your network starts toward the Claude API, Claude Console or claude.ai. Both labels describe direction as Anthropic sees it. A tool call to your MCP server therefore comes from an outbound address, although your own network receives it as incoming traffic. To select a list, identify the side that opens the connection.